**Secret managers that retain deleted secrets**

A secret manager connected to self-hosted Claude Managed Agents holds the secrets of vault credentials, and some managers keep a secret after it's deleted. AWS Secrets Manager and Azure Key Vault both do so: a deleted secret can be recovered until its recovery period is over. As a result, archiving or deleting a credential can leave the secret in existence for that period, whereas archiving on the hosted service purges it.